**Thinking on Claude Platform**

Thinking is a Claude Platform feature that lets a supported model, such as Claude Opus 5.6 (`claude-opus-5-6`), work through a problem before it answers, much as a person uses scratch paper. Claude determines how much thinking a given request needs, and it keeps that work apart from the answer itself. The tasks that gain the most are the ones with several steps, including debugging, analysis, and agent work.